An IT lead at a mid-sized company has been asked to roll Claude Code out to forty developers. Her organization already has the HIPAA configuration applied, and she wants a ready-made example of how to restrict the ways a coding session's content can leave a laptop.

The anthropics/claude-code repository on GitHub has one: the HIPAA settings example, documented in `examples/settings/README-hipaa.md`. It supplies two sample files, a `managed-settings.json` and a `managed-mcp.json`, written for an organization with the HIPAA configuration applied that wants to limit how session content can leave a developer's computer.

The files do not depend on that configuration being active. They apply whether or not the HIPAA configuration is in effect, so once deployed they take hold in either case. The README offers them as a sample and a starting point, and it lists edits to make before deployment.